**What a Tunnel token maps to in the compromise steps**

**Tunnel token** is what a tunnel's page displays, in place of a banner or a **Beta token**, when a Claude Enterprise organization doesn't have access to MCP tunnels. During a compromise response, the action available on that token decides which instructions apply:

| What you can do with the token | Steps to follow |
| --- | --- |
| Show its value | The steps for "This is a beta tunnel" |
| Only rotate it | The steps for a **Beta token** |